**Staging works and prod doesn't: same code, different Google Cloud project, HTTP 403 from Claude Models on Google Cloud (Anthropic managed). What should I compare?**

A 403 on this platform can come from Google, so compare two project-level things first.

1. **The service.** Confirm that `claude.googleapis.com` is enabled on the production project.
2. **The role.** Confirm that the identity calling in production has `roles/claude.user` or `roles/claude.admin` on that project.

Look at the failing path too. Organization-level routes, those starting with `/v1/organizations/`, need `roles/claude.admin`, and `roles/claude.user` isn't enough for them. If the service is enabled and the role fits the route, move on to the Claude API's usual causes of 403 Forbidden.